**Q: Our plugin's hook script has a token pasted into it. I'm copying the hook to managed settings on a shared remote machine for Claude Desktop SSH sessions. Is that a problem, and can I keep the token hidden from Claude?**

It is a problem, because other users of the machine can read the scripts and the hook. Take each secret, such as that token, out of both. Put it in a file that only the people the hook applies to can read, and have the script read it from there.

Hiding it from Claude isn't possible with this setup. Claude runs as those same people, so it can read the secret file too. Use only a secret that you're willing to give to those users and to Claude.